**Treating an Agent Skill as one more tool**

*I pictured Agent Skills as tools, so I planned to append the `pptx` skill to my `[]anthropic.ToolUnionParam` and drop code execution. Reasonable?*

Both parts of that plan need changing. In the Anthropic Go SDK, skills are loaded through the request's `Container` field, using the `OfContainers` variant of the union. They don't go in `Tools`. `Tools` still has a job, though: skills need a code execution tool, so one has to be declared there. Inside `anthropic.MessageNewParams` the two fields look like this:

```go
Container: anthropic.MessageCreateParamsContainerUnion{
    OfContainers: &anthropic.ContainerParams{Skills: skills},
},
Tools: []anthropic.ToolUnionParam{
    {OfCodeExecutionTool20260521: &anthropic.CodeExecutionTool20260521Param{}},
},
```

Here `skills` is a `[]anthropic.SkillParams` slice naming the skills to load, and the request goes to `client.Messages.New`.